Marcus already has a pipeline that creates Kubernetes Secrets for every service on his Amazon EKS cluster. While setting up his team's Claude Code sign-in endpoint, he wonders whether its pods need permission to read AWS Secrets Manager at all.

In the AWS example for Claude apps gateway, a working example rather than a supported production deployment, that permission is the `claude-gateway-secrets-read` managed policy. It is needed only when the pods read Secrets Manager themselves. The Secrets Store CSI driver's AWS provider works that way, because it uses the service account of the pod that mounts the secret. Since Marcus creates the Kubernetes Secrets another way, he drops the policy, leaving `--attach-policy-arn "$SECRETS_POLICY_ARN"` out of `eksctl create iamserviceaccount`. He keeps `claude-gateway-bedrock-invoke`, the policy for calling Amazon Bedrock.